`@base64d` does the decoding in the `jq` filter that displays a JWT-SVID's claims during Claude API federation checks. A JWT-SVID is a SPIFFE workload's signed JSON Web Token. Given the bare token on standard input, `split(".")[1]` selects the payload segment, the two `gsub` calls turn `-` into `+` and `_` into `/`, `@base64d` decodes the result, and `fromjson` parses it as JSON.

```bash
jq -rR 'split(".")[1] | gsub("-";"+") | gsub("_";"/") | @base64d | fromjson'
```